A team that wants to choose among high-performing foundation models (FMs) from more than one AI company, and to reach all of them through one API, is describing what Amazon Bedrock offers. The models come from leading AI companies like Anthropic, whose Claude models are part of the selection. Delivered as a fully managed service, Amazon Bedrock puts that single API in front of the different providers' models.